`cleared_tool_uses` is the count reported for tool result clearing in a Claude API response. When the `clear_tool_uses_20250919` strategy of context editing (beta header `context-management-2025-06-27`) is applied, its entry in `context_management.applied_edits` states how many tool uses were cleared and, in `cleared_input_tokens`, how many input tokens went with them. An entry for 8 tool uses and 50,000 tokens reads:

```json
{
  "type": "clear_tool_uses_20250919",
  "cleared_tool_uses": 8,
  "cleared_input_tokens": 50000
}
```